`caption-status` fires in the Zoom Video SDK for Web when caption status changes. It is one of the live transcription events in the events reference of the partner-built Zoom plugin for Claude. The payload has one required field, the boolean `autoCaption`, and four optional ones: `language` (string), `lang` (number), `sessionLanguage` (string) and `translationStarted` (boolean).

```typescript
client.on('caption-status', (payload: {
  autoCaption: boolean;
  language?: string;
  lang?: number;
  sessionLanguage?: string;
  translationStarted?: boolean;
}) => {});
```